**Pushing Okta sign-in settings to Macs running Claude Desktop**

To deliver Okta gateway single sign-on through your MDM, the issuer, client ID, and redirect port travel together inside one JSON string. Using **Export** in the Claude Desktop app is the easy way to get the encoding right, since it produces the format automatically. Written by hand in a macOS `.mobileconfig` payload, the result is:

```xml
<key>inferenceCredentialKind</key>
<string>interactive</string>
<key>inferenceGatewayOidc</key>
<string>{"issuer":"https://YOUR_ORG.okta.com","clientId":"YOUR_CLIENT_ID","redirectPort":53180}</string>
```

All three values sit under the one key `inferenceGatewayOidc`. Dotted per-field keys like `inferenceGatewayOidc.clientId` are the wrong shape.